# Questions and answers: what continues on a remote machine when Claude Desktop isn't connected

Claude Desktop's SSH sessions run Claude Code on a remote machine. These answers cover disconnects, refused keys, and the end of a session.

**Does a task on a Windows remote machine stop when Desktop disconnects?**
Not with Microsoft's OpenSSH Server 9.5, where the task keeps running while Desktop is disconnected. It also keeps running under any other SSH server that allows a program to outlive the connection that started it.

**The machine no longer accepts a user's key. Why does the log fill with failed logins?**
As long as a task still runs on a machine that refuses the user's key, Desktop keeps attempting to log in. Every attempt shows up in the SSH server's log as a failed login.

**Some log entries show a connection that closed with no login attempt. Are those the same thing?**
They can have a different cause. Desktop tests the SSH port by opening a connection to it and closing the connection without sending anything, so connections that end before any login can be these tests.

**Is a Windows remote machine clean once a session ends?**
Check it. Programs that Claude Code started can still be running after the session is over.

**Does Desktop's helper exit by itself on Windows?**
No. The helper is a program that Desktop installs with Claude Code by default. It lives in `~/.claude/remote/` and doesn't stop on its own, so include it when you look for leftover processes.